# Incident review: a profile cleanup that blocked a customer's bucket

**Setting.** Our platform offers Enterprise Frontier Safeguards (EFS) to customers on Claude Platform. One customer was bringing their own bucket and key.

**What happened.** An engineer deleted the customer's user profile after the bucket had been registered and created a new profile. The bucket's activation was then refused.

**Bucket repair.** We deleted the bucket's registration and registered the bucket again, using the customer's current user profile and a new bucket name. The customer received the new file and commands from **Finish setup**.

**Key repair.** Attaching the customer's key returned `key_profile_mismatch`. We read the external key's `user_profile_id` (our Go service sees it as `UserProfileID`, as C# does; Java uses `userProfileId` and PHP `userProfileID`) and found it wrong. Deleting an external key and adding it again is the fix when that field is wrong or missing and no workspace uses the key. Both conditions held, so we did that.

**First requests.** Once the workspace had the bucket, Messages API requests returned the 503 error `storage_not_ready`. We tried again after a minute, then verified the setup before sending any real traffic.

**A script we corrected.** During the review we found a registration script that dropped the user profile ID and retried whenever it saw `grant_required`. That error can come back when a customer's bucket is registered with their user profile ID, and retrying without the ID is ruled out. The script now stops and tells the operator to contact our Anthropic account team.